A contractor's laptop goes missing from a podcast-editing company, and it held a copy of the credential that the company's agent workers use. After cancelling the credential, the engineer wonders whether a thief's process could keep pulling jobs until some cached login expires.

For self-hosted sandboxes in Claude Managed Agents, a beta feature, the credential in question is the environment service key (`ANTHROPIC_ENVIRONMENT_KEY`). It authorizes two things: polling the environment's work queue and returning results to sessions. Revocation of this key is validated on every request. The next call that a worker makes with the revoked key is the point at which revocation takes effect.

The same check applies to the company's legitimate workers, since they present the same key. The engineer should generate the replacement right after revoking, store it in a secrets manager, and supply it to those workers.